A memory store's own ARN, as opposed to the ARN of an IAM role, can be read through the Anthropic Terraform provider (public beta). It stays the same permanently, but it can be missing: stores created without an ARN report null. The `anthropic_beta_bedrock_memory_stores` data source exposes the value on each entry of `items` as `resource_arn`, and this example skips the null cases.

```hcl
data "anthropic_beta_bedrock_memory_stores" "listing" {}

output "existing_arns" {
  value = [
    for s in data.anthropic_beta_bedrock_memory_stores.listing.items : s.resource_arn
    if s.resource_arn != null
  ]
}
```